Two things need tidying in a crossword-construction app: the run in which a Claude agent drafted clues for a finished puzzle, and, when a puzzle series is retired, the setup that all of the series' runs shared. The developer wonders whether a single cleanup call covers both.

Claude Managed Agents treats them as different objects. A run is a session and the shared setup is an environment, and the Anthropic Go SDK has a delete method for each.

```go
// One finished puzzle
_, err = client.Beta.Sessions.Delete(ctx, session.ID, anthropic.BetaSessionDeleteParams{})
if err != nil {
    panic(err)
}

// A retired series
_, err = client.Beta.Environments.Delete(ctx, environment.ID, anthropic.BetaEnvironmentDeleteParams{})
if err != nil {
    panic(err)
}
```

The environment call has a condition attached: it works only if no sessions reference that environment.